**Q: On-demand compaction beta: only on the summarize call, right?**

It goes on more than that call. On the Claude API, the request that asks for a summary needs the `compact-2026-09-04` beta, and so do the conversation's regular requests once the history holds that summary. After you replace earlier messages with the summary's content, every ordinary turn that sends this history has to carry the beta too. In Python, with `request` holding the model, `max_tokens`, system prompt and the history that now contains the summary:

```python
reply = client.beta.messages.create(**request, betas=["compact-2026-09-04"])
```

The regular turns don't include `compaction={"type": "summarize"}`, since that parameter belongs to the summary request. One simple approach is to send the beta on every turn of the conversation from the start.